**Q: For a ticket-triage job on Claude Opus 5.6, is `low` effort even worth testing, or should I leave the setting alone?**

Test it. Effort, set through `output_config.effort` in the Claude API, is the main control for how much Claude Opus 5.6 thinks, and its default is `medium`:

```json
{"output_config": {"effort": "medium"}}
```

Treat `medium` as the starting point, then run a sample of your real tickets at several levels, with `low` among them. For each level, record answer quality, token counts, and cost per task. Results measured on Claude Opus 5.5 can't substitute for this comparison, because a given level doesn't produce the same amount of thinking on Claude Opus 5.6 as it does on Claude Opus 5.5.